Priyanka has just joined a small support-tools company and cloned its screen-sharing project. The app fails at startup, and she wants to know the minimum configuration she must supply before anything runs.

The project uses the Zoom Cobrowse SDK. The Cobrowse SDK skill in the Zoom plugin (`partner-built/zoom-plugin` in the `anthropics/knowledge-work-plugins` repository) marks two `.env` keys as required. `ZOOM_SDK_KEY` serves as the SDK identity, and `ZOOM_SDK_SECRET` is used for SDK auth signing. The third standard key in the same table, `COBROWSE_BASE_URL`, is optional, so she can start without it.

Her `.env` file therefore needs these two lines, filled with real values:

```bash
ZOOM_SDK_KEY=
ZOOM_SDK_SECRET=
```

The skill adds that the secret should stay server-side.